**Order of Claude Tag instructions: does the channel's text come first or last?**

Last. Claude Tag, whose API is in beta for Claude Enterprise organizations, combines the `instructions` of every level rather than picking one. It joins them broadest first: your organization's Slack defaults, then the workspace, then the channel, with a blank line between the texts. Suppose the defaults say "Be concise.", the workspace says "Use metric units." and the channel says "Focus on shipping questions." The text that applies in the channel is:

```text
Be concise.

Use metric units.

Focus on shipping questions.
```

When no level has any instructions, the value is `null`. A code channel, one started from a parent channel, can have an extra level between it and the workspace.